# Feedback loops in Agent Skills

An Agent Skill is a set of instructions in a `SKILL.md` file, plus optional reference files and scripts, that Claude reads when the Skill becomes relevant to a task. One common way to structure those instructions is the feedback loop: run a validator, fix the errors, and repeat. A validator is whatever the work gets checked against. Writing this loop into a Skill greatly improves output quality, and it catches errors early.

The validator takes one of two forms, depending on whether the Skill includes code.

**Without code, a document is the validator.** A content-writing Skill can use a reference file such as `STYLE_GUIDE.md`. Claude performs the check by reading the guide and comparing its draft to it. The instructions have Claude draft the content, then review it against a checklist that covers terminology consistency, the standard example format and the presence of all required sections. Each issue is noted with a specific section reference, the content is revised, and the checklist is reviewed again. Claude finalizes and saves the document only when every requirement is met.

**With code, a script is the validator.** A Skill that edits Word documents can have Claude change `word/document.xml` and immediately run `python ooxml/scripts/validate.py unpacked_dir/`. If validation fails, Claude reads the error message carefully, fixes the XML and validates again. Once validation passes, and only then, it rebuilds the file with `python ooxml/scripts/pack.py unpacked_dir/ output.docx` and tests the output document.

Both versions contain an explicit gate. The first says "Only proceed when all requirements are met," and the second says "Only proceed when validation passes."